A hobbyist's Python chat bot for a tabletop gaming group generates world maps, which takes minutes. A reviewer comments that since the tool already uses `@beta_async_tool` and the client is `AsyncAnthropic`, Claude should be able to keep chatting during generation. It doesn't.

Two meanings share one word. `AsyncAnthropic` and `@beta_async_tool` concern async functions in Python code. Async tools on the Claude Messages API are unrelated: they mean answering a slow call right away and sending its result later in the conversation.

To get that behavior, the bot declares `{ "type": "wait_20261101", "name": "wait" }` in `tools` and answers the map call with a running result:

```json
{ "type": "tool_result", "tool_use_id": "toolu_01", "content": "Map generation started.", "status": "running" }
```

When the map is done, it sends another `tool_result` for `toolu_01` with the outcome.